An agent that has a second request write a summary while the session keeps going, then swaps it in, is doing background compaction. Done purely on the client against a preserved-thinking model like Claude Fable 5.2, the swap edits history, and the Claude API no longer accepts the later `thinking` blocks as matching. Compaction that keeps the tail of the conversation has the same problem. Making either pattern append-only with respect to the check takes on-demand compaction, which is available through the `compact-2026-09-04` beta.